Roughly 7.5 percentage points is the pass-rate gain Anthropic saw for a Claude Haiku 4.5 executor on an internal coding benchmark, with the built-in default of the Claude API's advisor tool (beta) as the baseline. The gain came from a close variant of the alternative Haiku coding system prompt, which steers the executor toward consulting the advisor model. That variant predates the exemption for read-only commands in the Hard rule, the prompt's required consult before the first state-changing action.